Only connections to Anthropic go through the forward proxy of a Claude Enterprise MCP tunnel stack, which is why `NO_PROXY` is unnecessary. `HTTP_PROXY` has to stay unset. The tunnel client and the setup component each learn where the forward proxy is from one variable, whose address begins with `http://`. That variable is `HTTPS_PROXY`, shown here as a Helm `extraEnv` entry:

```yaml
- {name: HTTPS_PROXY, value: "http://proxy.example.corp:3128"}
```